To find out who created a service account's membership in a workspace, look for the tagged ID of the creating actor, which has the form `user_...` or `svac_...`. The public beta Anthropic Terraform provider reports this ID as a read-only String. On the `anthropic_workspace_service_account` resource, the attribute that carries it is named `created_by_actor_id`.